**`setup/agent-config.ts` in the Chat SDK × Claude Managed Agents quickstart**

`setup/agent-config.ts` holds the model and the system prompt of the research analyst in the Chat SDK × Claude Managed Agents quickstart (`managed-agents/chat-sdk` in the anthropics/claude-quickstarts repository). Those two settings are the agent's entire behavior, and the agent's name is defined in the same file. After an edit, the change is pushed onto the existing agent as a new version with this command:

```bash
npm run update-agent
```

Re-running `npm run setup` instead would create a duplicate agent.